**Turn on file checks (beta)** is the Inference hooks setup step that a Claude Enterprise organization follows to start checking Microsoft Purview sensitivity labels on uploads. Among the rules added to the AI security server during that step, include one that reads `file.sensitivity_labels.type` in each file frame, the message describing an uploaded file that awaits an allow or deny verdict. Before relying on the rule, run it against files that the organization labeled.